`/plugins` is the folder in the anthropics/claude-plugins-official repository that holds internal plugins, meaning the ones that Anthropic team members develop and that Anthropic maintains. One of its subfolders has a special purpose: `/plugins/example-plugin` is the reference implementation, which the repository's README points to as the model to look at for an Anthropic plugin.